Controlling when a GoHighLevel AI agent is allowed to answer or follow up involves several settings: its working hours, its days off, the time zone, the message that goes out outside hours, and pauses after a person writes. Within the AI Agents for GoHighLevel plugin from MakeBox, the skill that handles these timing settings is `set-agent-hours`.